**Q: Engineering plugin for Claude: what's it for, and do I need integrations before it does anything?**

The Engineering plugin is built to streamline engineering workflows. It covers standups, code review, architecture decisions, incident response and technical documentation. Integrations are not a precondition, since the plugin works either with your existing tools or standalone. Two of its skills matter for design work in Claude Cowork: /system-design, which designs systems, services and architectures, and /architecture, which creates or evaluates an architecture decision record (ADR). If you do want Claude to work directly in a tool such as Confluence or GitHub, add a connector for that tool.